An extra run appears on a Wednesday afternoon, well outside the usual timetable, and Devraj, an engineer at a property management firm, suspects that the timer on his Managed Agents deployment is misfiring. He wants to settle that before changing any settings.

In the Claude API beta, `BetaManagedAgentsTriggerType` states what triggered a deployment run. The Wednesday run carries this value:

```
"manual"
```

A `"manual"` run was started manually, by creating a session directly against the deployment. The deployment's cron schedule did not fire it, since runs fired that way have the value `"schedule"`, and the type allows only these two strings. Devraj leaves the schedule alone and asks his teammates which of them created a session against the deployment that afternoon.